Priya maintains a billing service and asked Claude Code to work out a database migration before touching anything. A proposal has now appeared in her terminal, and she wants to inspect every change by hand because the tables are unfamiliar to her.

She is at the approval prompt of plan mode, the Claude Code permission mode in which Claude researches and proposes changes before starting the work. The prompt has three answers. **Yes, and use auto mode** approves the plan and begins in auto mode, where a classifier model reviews actions in her place; the label differs when auto mode is unavailable or bypass permissions are enabled. **Yes, manually approve edits** approves the plan and has her review each edit individually. **No, keep planning** holds the session in plan mode so she can say what to change.

Priya picks **Yes, manually approve edits**.